**If a request goes through with `drop_block`, Claude still has its earlier reasoning, right? We inject a reminder each turn and strip it on the next one (Claude Fable 5.2).**

It doesn't. Under preserved thinking on the Claude API, a `thinking` block is valid only for the exact `system` prompt, `tools` and preceding messages that produced it. Stripping the reminder edits an earlier turn, which invalidates every thinking block after that point. Opting into `drop_block` leaves the edit in place and changes only the symptom: where you would have seen a 400, the reasoning now disappears without any failure to alert you. The Claude Fable 5.2 migration guide calls the option a stopgap. The repair is to make the reminder append-only, so that nothing already sent gets rewritten.